**Q: IT admin here. Can Claude Desktop be configured for a company?**

Yes. Claude Desktop supports enterprise configuration, and that is the term to search for. The Claude Help Center has an article titled "Enterprise configuration" in the General group of its Claude Desktop collection. That article is separate from the two platform deployment guides, "Deploy Claude Desktop for Windows" and "Deploy Claude Desktop for macOS." An administrator who is planning a company rollout of Claude Desktop can read the deployment guide for the relevant operating system together with the enterprise configuration article.